A warehouse inventory agent has strict tools, meaning tools marked `strict: true`. One field in a tool's schema looks like this, and requests return 400 errors after the move to Claude Opus 5.6:

```json
{"type": "string", "nullable": true}
```

With strict tool use or structured outputs, Claude Opus 5.6 returns a 400 error for most keywords that aren't part of JSON Schema. The developer should remove them. The `nullable` keyword has a direct replacement, an `anyOf` that lists the original schema alongside `{"type": "null"}`:

```json
{"anyOf": [{"type": "string"}, {"type": "null"}]}
```

Timing matters here. Changing a tool's schema counts as an edit, and Claude Opus 5.6 conversations need to be append-only. When a thinking block is sent back, the API checks that the `tools` before it are unchanged, and by default a failed check returns a 400 error. The corrected schema is best introduced in new conversations.